Counsel preparing a demand letter gets a chance to fill gaps before any intake record is written to disk. Claude is instructed to present the intake as a draft first, point out the parts that look thin, and ask for additions with a line such as "Here's the intake. I notice [thin spots]. Before I save, anything to add?" This confirm-before-writing step comes from `demand-intake`, a pre-drafting skill in the litigation-legal plugin of Anthropic's claude-for-legal repository on GitHub.